`upstream.allowed_ips` limits the addresses that the proxy of a Claude Enterprise MCP tunnel stack can reach. In the Helm `values.yaml`, `upstream` is a sibling of `routes`, the named internal URLs of your servers:

```yaml
gateway:
  config:
    routes:
      search: http://10.0.12.7:9000
    upstream:
      allowed_ips:
        - <narrowest IPv4 range covering your servers>
```

Setting the list replaces the default private ranges rather than extending them. Keep each IPv4 range as tight as possible while still covering every routed server, which protects against server-side request forgery.